Before benchmarking a flashcard generator for chemistry students, a developer copies every reasoning depth listed for her Claude model into a test plan, from shallowest to deepest. She has not looked at how the app configures thinking.

That list alone is not enough. On the Claude API, the usable values of `output_config.effort` depend on two things together: the model, and the `thinking` setting that the code sends. Some `thinking` settings cause the top effort levels to be rejected with a 400.

Before an effort sweep, the replay of one sample at each level, she finds the `thinking` setting in her request code, reads the model's full thinking and effort rules, and keeps only the levels accepted with that setting. Altering `thinking` to unlock a level needs its own check, because some current models reject a disabled or budgeted `thinking` configuration with a 400.